Three test requests go out near the start of Claude Code's preserved thinking check. Their job is to confirm that the Claude API reports an edit made on purpose, which matters because edits to the `system` prompt, `tools`, or prior messages invalidate later `thinking` blocks. Just before them, the skill determines whether the integration is affected at all. The requests are real, cost the model's normal rates, and need your approval. This is Scope, the first of five steps in the `claude-api` skill's `/claude-api preserved-thinking-migration`.